Henrik wrote a custom Claude Code command for his support team that builds a ticket reference from an argument. It contains this line:

```
Look up ticket ID$1
```

Since an update, Claude receives the literal text `ID$1`, with no ticket number filled in.

Claude Code 2.1.347 (December 14, 2026) changed argument placeholders in skills and commands. A `$N`, meaning a dollar sign followed by a number, stays as written when it comes after one or two capital letters. `ID` is two capitals, so Henrik's placeholder is left alone. The replacement is `$ARGUMENTS[1]`:

```
Look up ticket ID$ARGUMENTS[1]
```

He should search the team's skills as well as its commands for the same pattern, because the change applies to both.